**Design note: readiness and handoff for a Cloud KMS key on Claude Platform**

Our rollout of a customer-managed encryption key (CMEK) involves two people. A cloud administrator creates the key in Google Cloud KMS, and a Claude Platform Organization Admin adds it in Claude. This note records what each side confirms and what passes between them.

*Claude side.* The Organization Admin verifies three things before asking for a key: the organization has CMEK turned on, its Compliance API is on, and it holds Anthropic's approval for Access Transparency.

*Google Cloud side.* The cloud administrator enables the Data Read and Data Write types of Cloud KMS Data Access audit logs. Their default state is off, and Cloud Logging relies on them to record Anthropic's use of the key. The administrator also checks for `constraints/iam.allowedPolicyMemberDomains`, the domain restricted sharing policy. An enforced policy prevents the grant to Anthropic's service account. In that case we either add a project-level exception or allow Anthropic's Cloud Identity customer ID, which we would request from Anthropic.

*First handoff.* The Organization Admin sends the Anthropic organization ID, meaning the UUID minus its `org_` prefix, copied from the Organization page in the Claude Console settings. The key's creator needs it for the organization label.

*Second handoff.* Once the key is created and Anthropic has access, the cloud administrator returns the key's full resource name, in the form `projects/<your-project-id>/locations/<region>/keyRings/<your-keyring-name>/cryptoKeys/<your-key-name>`. The key's **Actions** menu offers **Copy resource name** for this, and `gcloud kms keys describe` with `--format="value(name)"` is the command-line route.